A workshop facilitator's tool already stores small JSON records on Confluence pages. Now he wants the same records on brainstorming whiteboards and on individual comments, and he expects to learn a new set of calls for each.

He doesn't have to. Those records are content properties, arbitrary JSON attached to content, and the confluence-api skill in Anthropic's claude-tag-plugins repository says the v2 endpoints repeat the page pattern:

```
GET/POST /api/v2/pages/{id}/properties
GET/PUT/DELETE /api/v2/pages/{id}/properties/{propId}
```

The same pattern applies under `/blogposts/`, `/comments/`, `/attachments/`, `/spaces/`, `/custom-content/`, `/whiteboards/` and `/databases/`. He swaps `/pages/` for `/whiteboards/` on a board. For comments, the single `/comments/` path covers both footer comments (the thread at the bottom of a page) and inline comments (anchored to highlighted text). A POST sends `{"key","value":<any JSON>}`, and a PUT requires `version.number`.